# Retrospective: why a coding agent kept starting over

In this illustrative case, a team used Claude with the memory tool to build a library-lending app over many sessions. The tool, available on every model, gives Claude persistent files under `/memories`, stored by the team's own application. Three problems appeared, and each maps to part of the multisession software development pattern.

**Scattered notes.** The team had planned no file structure, and notes piled up ad hoc as work went along. For projects that span multiple sessions, memory files should be established deliberately, so that they act as a recovery mechanism and each session picks up the state the last one recorded. The team added an initializer session, a first session that prepares memory before any substantive work. It wrote three things:

- a progress log, tracking what has been done and what comes next;
- a feature checklist, defining the scope of work;
- a reference to the startup script that the project needs.

**Repeated exploration.** Sessions had little usable state to load, so time went into rereading code and reconsidering settled choices. Under the pattern, every later session opens by reading the memory files, which restores project state without that detour. It also updates the progress log before ending, noting what was completed and what remains, so its successor starts from accurate information.

**False completions.** "Renew a loan" was ticked off as soon as its code existed, yet renewal failed when someone ran it from start to finish. The pattern's key principle covers this: work on one feature at a time, and mark it complete only once end-to-end verification shows that it works. Written code is not the threshold. Following this rule keeps the progress log accurate from one session to the next.